The `target` field of a PluginShare, the object that List Plugin Shares returns in the Claude Plugins API for Claude Enterprise organizations, says who the Plugin is shared with. It is one of three objects. `type: "organization"` means every member of the organization and has no other field. `type: "rbac_group"` adds `rbac_group_id`, the RBAC Group's ID. `type: "organization_member"` adds `user_id`, the member's User ID. An organization-wide share looks like this:

```json
"target": {
  "type": "organization"
}
```